# Troubleshooting: `multiagent` settings changed unexpectedly after an agent update

**Scope:** Claude Managed Agents, in beta (header `managed-agents-2026-04-01`). Some agent behavior differs on Amazon Bedrock.

An agent is a reusable, versioned configuration. Its `multiagent` block lets it hand work to other agents as subagents or in dynamic workflows. Each symptom below follows from how updates treat that block.

**Symptom: settings you never mentioned went back to their defaults.**
Check the block's `type` on both sides. When either the stored block or your update is of the `coordinator` type, nothing is merged. The update replaces the entire block, and every setting it leaves out takes its default. Send each setting you want to keep.

**Symptom: an old setting survived although you left it out.**
This is expected when the stored block and the update are both `multiagent_20261001`. The update is merged, so omission keeps the stored value at the top of the block and also within `subagents` or `workflows`.

**Symptom: you added one delegate and the others disappeared.**
Merging does not extend to `predefined_agents`. The list you send takes the place of the stored list, so it has to contain every agent you want listed.

**Symptom: dynamic workflows are on after you sent `"workflows": null`.**
Inside the block, `null` means "reset this setting to its default", and the default for `workflows` is on. It does not disable the feature.

**Symptom: fields inside a setting were lost when you switched its `type`.**
In a merged update, a setting that arrives with a new `type`, for example `{"type": "disabled"}`, overwrites the stored setting. Any fields missing from what you sent take their defaults rather than their earlier values.